**Unified Claude and Cowork (local mode)**

Unified Claude, which combines chat and Claude Cowork in one experience, changes where a member's work runs under the unified HIPAA configuration on Enterprise plans. Once it is on for a member, their new tasks run in the cloud, and that member can no longer start a new task in Cowork (local mode), meaning Cowork in Claude Desktop on their own computer. Members who should stay on Cowork (local mode) need a custom role that leaves out unified Claude.